**Troubleshooting: an agent harness carried over to Claude Fable 5.2 or Claude Mythos 5.2**

A harness is the code and set of instructions that run a model as an agent. When one built for an earlier Claude model is pointed at Claude Fable 5.2 or Claude Mythos 5.2, these Claude Platform pages address the questions that come up.

*Symptom: it is unclear whether the request code is still right, or whether the model is available to you.*
Read "What's New in Claude Fable 5.2" at `https://platform.claude.com/docs/en/models/fable-5-2/whats-new-fable-5-2.md`. API changes, availability and capabilities are there, for Claude Mythos 5.2 as well as Claude Fable 5.2.

*Symptom: requests succeed, but the team has concerns about the prompts.*
Read "Prompting Claude Fable 5.2" at `https://platform.claude.com/docs/en/build-with-claude/prompt-engineering/prompting-claude-fable-5-2.md`, which likewise serves both models. Instructions and harnesses written for earlier models are one of its topics. The others are effort, early stopping, approvals, code ownership, progress updates, subagents, built-up caution, and reports and refusals. It includes prompt text, and it gives an order for applying the advice, so look up that order before editing.

*Symptom: runs cost more than planned, or a deadline needs to reach the model.*
Read the cost optimization page at `https://platform.claude.com/docs/en/about-claude/models/optimizing-for-cost-and-intelligence.md`. For spending, it has budget controls, measured cost levers, cache and batch savings, multi-model guidance, and cost-per-task comparisons of effort and of models. For deadlines, it explains how to tell the model that time matters and show it the elapsed time.